Telemetry records in Claude for Government are tied to people: each record that a product sends to the agency's OpenTelemetry collector identifies the member. One product places an extra requirement on that collector. For Claude for Microsoft 365, the collector at the address in the **Telemetry endpoint** setting must also accept cross-origin requests from the agency's Claude for Government host.